# Sizing example: what three tenants require on self-hosted Claude Managed Agents

A software vendor plans to run agents for three tenants, named here Alder, Birch, and Cedar. Alder also runs untrusted code alongside trusted code. How many pieces does the vendor provision?

**Deployments: four.** Every tenant needs its own, and each trust level is set up like a tenant, so Alder counts twice.

**Databases, server API keys, and worker groups: four of each.** A deployment has its own database, its own key, and its own workers, which are the programs that run agent tools in sandboxes.

**Model gateway header values: four, if a gateway is used.** Each deployment sets a distinct value for a header such as `x-tenant-id` under `inference.headers`, which lets the gateway tell the deployments apart.

**Secret manager: four separate sets of secrets, if one is used.** The deployments' secrets must stay apart there.

**Extra ports for the console: none.** The console webpage is on by default and shares each server's API address and port. Whoever can reach that address can load the page, while any action needs a sign-in through the identity provider. The vendor can turn it off where nobody needs it.

One field won't reflect this layout. A workload authorization grant, which identifies the agent and not a user, carries a tenant ID and a workspace ID beside the agent ID. In the documented grant setup both are always `default`, so neither will read "Birch". The grant also carries any scope and any authorization server tenant (`aud_tenant`) set on a `wag` vault credential.